Ambiguous normative wording in a Model Context Protocol (MCP) proposal is cheaper to correct before the SEP reaches `Final`, and writing a test tends to bring it to light. For that reason the SEP's author is often the best person to write the conformance scenario, which is coded in TypeScript. Accountability for making sure the scenario exists still belongs to the sponsor, according to SEP-2484, created 2026-03-27.